**What the `<thought_process>` steps cover**

The `<thought_process>` tag holds numbered reasoning steps in the chain-of-thought examples of the Claude Cookbook guide "Text to SQL with Claude" (September 23, 2024). The steps go through which tables to use, how to join them, which filter to apply, and which columns or aggregate to return. For "List all employees in the HR department." they read:

```
<thought_process>
1. We need to join the employees and departments tables.
2. We'll match employees.department_id with departments.id.
3. We'll filter for the HR department.
4. We only need to return the employee names.
</thought_process>
```

A second example ends by averaging the salary column over filtered rows.